**Cleaning up helpers left over when the lead finishes**

Spawned helpers run as background asyncio tasks, so some may still be tracked once the lead agent's run ends, for example if the lead never dismissed them with `kill_subagents`. The Claude Cookbook's async subagents recipe (June 2026, Anthropic Python SDK) handles this in code: it loops over the remaining tasks, cancels each one, and gathers them before returning.

```python
for t in helpers.values():
    t.cancel()
await asyncio.gather(*helpers.values(), return_exceptions=True)
```

These lines form the `finally` clause of the `try`/`finally` that surrounds the lead's run in `run_spawn_lead`.